A mobile developer has finished a feature that works and passes its tests, but the code is repetitive and clumsy. Before opening a pull request he wants it tidied, and he does not want a full hunt for bugs at this stage.

The command for this in Claude Code, Anthropic's agentic coding tool, is:

```
/simplify
```

Version 2.1.154 changed `/simplify` to run a cleanup-only review and apply the fixes. The review covers four areas: reuse, simplification, efficiency and altitude. This replaced the earlier behavior, from version 2.1.152, in which `/simplify` invoked `/code-review --fix`. The 2.1.154 changelog describes `/code-review --fix` as the full bug-hunting review, so after that release the developer's cleanup request no longer sets it off.